**`CLAUDE_CODE_DISABLE_MOUNTED_DRIVE_RM_PROMPT` and `*` targets**

`CLAUDE_CODE_DISABLE_MOUNTED_DRIVE_RM_PROMPT=1` disables the mounted drive prompt in Claude Code, which otherwise guards `rm` commands on mounted drive paths such as `/Volumes/USB/build`. A target containing a `*` is an exception that the variable leaves in place. In Manual mode with an allow rule for `rm`, a command like `rm -rf build/*` on a mounted drive path still brings up a permission prompt. You have two ways forward: approve the prompt so the command runs, or tell Claude to name every target individually with no `*`.